**`thread_not_found` is the 404 that calls for a replay**

`thread_not_found` signals that the Claude API can't continue a message thread, a beta feature that holds a conversation on the server for a short time. It arrives with HTTP 404 in `error.details.error_code`, and the response gives no cause. Replay, meaning a new create request with the full conversation, only after seeing that code. The status alone is ambiguous, because asking for a model that does not exist returns a 404 too.